An IT administrator has been asked to add a document review integration to Claude and first wants an inventory of the operations it exposes. The Kolena connector's listing in the Claude marketplace shows 20 tools, and every name begins with the prefix `kolena_`.

Going by their names, the tools cover agents (four tools, such as `kolena_create_agent`), folders (three, such as `kolena_list_folders`), prompts (four, such as `kolena_run_prompts`), uploads (`kolena_create_upload_target`), runs (four, such as `kolena_get_run`), accounts (`kolena_list_accounts`), workspaces (`kolena_list_workspaces`), billing (`kolena_get_billing_summary`) and usage (`kolena_list_usage_records`). Those groups add up to 20. An agent, in Kolena's terms, is a codified document review that applies the same rules to every document arriving afterwards. The shared prefix lets the administrator recognize a tool as Kolena's from its name.